**Q: Finishing `/ramp` doesn't automatically clear me for a real client, correct? That's still up to my professor?**

Correct on both counts. The `/ramp` skill, which handles semester onboarding for students in the legal-clinic plugin of Anthropic's claude-for-legal repository, does not certify a student as ready. The professor decides when a student takes a real case. Completing the walkthrough means that you have heard how the clinic works, toured the commands, done three practice exercises (an intake, a draft and a research roadmap) and covered the verification habits. None of that counts as a sign-off, and the readiness decision stays with the professor who supervises the clinic.